**Q: Our daily actives divided by monthly actives comes out at 0.15. I read that as people using us only occasionally. Fair?**

That reading agrees with the metrics-review skill in Anthropic's product-management plugin. It calls the DAU/MAU ratio (daily over monthly active users) stickiness, and says values below 0.2 suggest infrequent usage while values above 0.5 indicate a daily habit. The skill adds two points. The trend matters more than the absolute number, so check whether active usage is growing, flat or declining. Active users should also be segmented by type, because power users and casual users behave very differently.